Where does the session ID come from when a Python webhook handler runs a claimed item for a self-hosted Claude Managed Agents worker (beta)? It is nested one level down in the item yielded by the poller, at `work.data.id`. The top-level `work.id` identifies the work item itself, and the per-session secret is at `work.secret`.

```python
worker = client.beta.environments.work.worker(workdir="/workspace")
await worker.handle_item(
    session_id=work.data.id,
    work_id=work.id,
    work_secret=work.secret,
    environment_id=environment_id,
    environment_key=environment_key,
)
```